**Textbook passage: observing an organization with the Claude Admin API**

An administrator often needs to look at an Anthropic organization without changing it. The Claude Admin API, rooted at `https://api.anthropic.com/v1/organizations/*`, answers three such questions through different endpoints.

*Which organization is this?* A request to `GET /v1/organizations/me` returns information about the organization itself. The Python SDK places the method directly on the root accessor, `client.beta.organization.retrieve()`, and the `ant` CLI equivalent is `ant beta:organization retrieve`.

*What limits apply?* Rate limits are listed at two scopes. The organization-wide call, backed by `GET /v1/organizations/rate_limits`, has the form `client.beta.organization.rate_limits.list(model=..., group_type=...)`. One workspace's limits come from `client.beta.organization.workspaces.rate_limits.list(workspace_id)`. Both lists are paginated, and the Python iterator fetches further pages automatically.

*What was used, and what did it cost?* The Usage and Cost Analytics API, which is in beta, serves Console and Claude Enterprise organizations alike. It has two resources, and each has one listed operation:

| Subject | REST path | Python | CLI |
| --- | --- | --- | --- |
| Usage | `/v1/organizations/analytics/usage` | `client.beta.organization.analytics.usage`, method `list` | `ant beta:organization:analytics:usage list` |
| Cost | `/v1/organizations/analytics/cost` | `client.beta.organization.analytics.cost`, method `list` | `ant beta:organization:analytics:cost list` |

This API is distinct from the Claude Enterprise Analytics API, although the two share the `.analytics` accessor. It also differs from the older reports at `GET /v1/organizations/usage_report/messages` and `GET /v1/organizations/cost_report`, which are legacy, remain supported, and are called with raw HTTP because the SDKs omit them.